**Q: I assumed that once I install community skills for Claude for Legal, I have to go hunting for updates and new ones by hand. Is that so?**

No, the `legal-builder-hub` plugin in Anthropic's Claude for Legal has agents for that. Community Skill Updater (`/legal-builder-hub:auto-updater`) checks for updates to the community skills you have installed. Registry Sync is a scheduled agent with no slash command listed; it periodically checks watched registries for new and updated skills. For discovering skills you don't yet have, Community Skill Recommender (`/legal-builder-hub:related-skills-surfacer`) suggests community skills based on your recent activity in other plugins. So updates, registry changes and suggestions each have a dedicated agent.